**Q: I figured I could put `*` in `builtinBrowserAllowedDomains` to allow everything, and that `example.com` would take care of all its subdomains. Neither seems to work in Claude Desktop. What did I get wrong?**

Both assumptions are off. In Claude Desktop on 3P (third-party deployments), `builtinBrowserAllowedDomains` names the sites Claude may use in the built-in browser when the default site policy is `block`. Its entries are written like the plain entries of the `allowedEgressHosts` key, with two differences.

First, `example.com` covers `www.example.com` as well, but no other subdomain, so `docs.example.com` is not included by that entry.

Second, three kinds of entry are ignored: a bare `*`, the `$packageManagers` value, and a wildcard on a public suffix, such as `*.co.uk`. Your `*` therefore allowed nothing.